**The CommandHandler class in the Zoom plugin's Windows Video SDK example**

The Zoom plugin in Anthropic's knowledge-work-plugins repository organizes its C++ command channel code around one class, `CommandHandler`. The command channel is the Zoom Video SDK's means of passing custom data between participants, and the class covers sending, receiving and connection status. Its header includes `zoom_video_sdk_interface.h` and uses `USING_ZOOM_VIDEO_SDK_NAMESPACE`. Besides the constructor, the public interface is:

```cpp
bool SendToAll(const std::wstring& command);
bool SendToUser(IZoomVideoSDKUser* user, const std::wstring& command);
bool IsConnected() const { return m_connected; }
void OnCommandReceived(IZoomVideoSDKUser* sender, const zchar_t* command);
void OnConnectResult(bool success);
using MessageCallback = std::function<void(IZoomVideoSDKUser*, const std::wstring&)>;
void SetMessageHandler(MessageCallback callback) { m_callback = callback; }
```

The constructor does not fetch the channel. Instead, the first send calls `m_sdk->getCmdChannel()` on the `IZoomVideoSDK` to obtain the `IZoomVideoSDKCmdChannel*`, and the send returns false if that pointer remains null. A null target user also makes `SendToUser` return false.

Events reach the class through a delegate. A class derived from `IZoomVideoSDKDelegate` overrides `onCommandReceived(IZoomVideoSDKUser* sender, const zchar_t* strCmd)` and `onCommandChannelConnectResult(bool isSuccess)`, then passes them on to `OnCommandReceived` and `OnConnectResult`. The latter saves the result in `m_connected`, the flag that `IsConnected` reports.

`OnCommandReceived` does nothing when either the sender or the command is null. With valid arguments it builds a `std::wstring` from the `const zchar_t*` text, logs that string with `sender->getUserName()`, and invokes the callback registered through `SetMessageHandler` if there is one.